**Questions from a finance team about project tag reporting**

These answers cover project tags in Claude Enterprise: labels such as `cost_code` = `CC-4410` on claude.ai projects. The category, `cost_code`, is called the tag key. Eligible organizations can set tags through the Admin API, which is in beta for this feature (`ce-project-tags-2026-10-09`).

**Where do we see the totals?**
Open **Organization settings** in claude.ai, go to the spend by project or tag page at claude.ai/admin-settings/usage/projects, and group by the tag key you care about.

**Do those totals reflect only project tags?**
No. Tags on chats and sessions are counted on that page too.

**We retagged a project this morning. Why hasn't the report moved?**
Some hours can pass before a change reaches reports.

**Will a project's tags capture all of a team's Claude usage?**
Not necessarily. They apply to usage inside the tagged project alone, and only some Claude products are covered.

**Can our engineers ask the project tag endpoints for every project, then tag them all?**
Those endpoints offer no project listing. IDs come from elsewhere, and the route differs between classic projects and projects in the new projects experience.

**Most of ours are classic projects. Can we paste IDs from the browser?**
That won't work. A classic project, the kind that bundles chats, is addressed by an ID beginning with `claude_proj_`, and the claude.ai URL shows a different one. Three sources provide the right ID: the Analytics API, the Compliance API, and a CSV export in claude.ai.